`is_active`, `expires_at` and `created_by_id` describe each key in the `api_keys` list that Anthropic's Compliance API returns from `GET /v1/compliance/organizations/{organization_id}/settings`. When `is_active` is false, the key has been deactivated: it stays in the list for audit visibility but cannot authenticate requests. `expires_at` gives the time at which the key stops authenticating and is null for a key that does not expire. `created_by_id` identifies the user who created the key, and it is null when automation created the key or the creator's account no longer exists.